**`ANTHROPIC_WORK_SECRET`: handling rules**

`ANTHROPIC_WORK_SECRET` carries a work item's secret, the credential that Anthropic issues for one session, into a self-hosted Claude Managed Agents (beta) sandbox. Two rules apply to it. Pass it only into the sandbox that serves that session, and never log it. The worker's environment variables are readable by the commands that the agent runs, so anything placed in the sandbox's environment is within the agent's reach. Limit what you pass in accordingly.